Claude Opus 3 outlasted the Claude Sonnet 3.5 models on Anthropic-operated platforms even though it was deprecated first. The notice for `claude-3-opus-20240229` came on June 30, 2025, and its retirement followed on January 5, 2026. For `claude-3-5-sonnet-20240620` and `claude-3-5-sonnet-20241022`, the notice arrived on August 13, 2025 and retirement on October 28, 2025. Deprecation leaves a model functional but no longer recommended, and retirement makes requests to it fail. All three IDs are now retired on the Claude API.